**Worked Example: Pricing a Long Prompt to Claude Sonnet 4 at August 2025 Rates**

When Anthropic gave Claude Sonnet 4 a 1M token context window in August 2025, it set two price levels on the Anthropic API, chosen by prompt size. The higher level accounted for increased computational requirements. MTok stands for one million tokens.

| Prompt size | Input | Output |
|---|---|---|
| ≤ 200K tokens | $3 / MTok | $15 / MTok |
| > 200K tokens | $6 / MTok | $22.50 / MTok |

Suppose a team wants Claude Sonnet 4 to relate a set of research papers to one another. Anthropic calls this use case document synthesis: processing extensive sets such as legal contracts, research papers or technical specifications, and analyzing relationships across hundreds of documents with full context maintained. It said that dozens of research papers, or a codebase of over 75,000 lines, could be processed in one request.

**Case A: a 150,000-token prompt and a 4,000-token reply.** The first row applies. Input is 0.15 × $3 = $0.45, and output is 0.004 × $15 = $0.06, for a total of $0.51.

**Case B: a 500,000-token prompt and a 4,000-token reply.** The second row applies. Input is 0.5 × $6 = $3.00, and output is 0.004 × $22.50 = $0.09, for a total of $3.09.

Two features can lower these totals. Anthropic said that the 1M window can be used with batch processing for an additional 50% cost savings, which would bring Case B to about $1.55. It also said that prompt caching, combined with long context, can reduce both latency and costs for Claude Sonnet 4.